Tomas is both a tenant administrator and an organization owner in Claude for Government. He has just saved a setting and can't tell whether it affects his own bureau or the whole agency, since the page looks the same in both places.

That page is **Config**, under **Settings** in the web portal, and it sets product behavior for the people an administrator manages. The tenant, meaning the agency's deployment, and each organization inside it have the same page. Each level starts from the one above it, so an organization begins with the tenant's values.

The scope bar at the top of Config shows which level is being edited. For a bureau-only change, Tomas opens Config in the organization's admin view and checks the scope bar before saving. For agency-wide values, he opens Config in the tenant view.